Gunnar's prototype traces its Claude calls, and launch is next week. His services hold the monitoring vendor's token directly, and he needs a sensible configuration for real traffic.

The recommended production setup for Claude's OpenTelemetry tracing (in beta) has three parts:

1. Export the Claude SDK's spans with `BatchSpanProcessor` rather than `SimpleSpanProcessor`, through an OpenTelemetry Collector. The Collector is a vendor-neutral proxy that batches, retries, redacts, and fans spans out, so application code never holds vendor credentials.
2. Keep the SDK's `content_mode` on `metadata_only` until his data policy says otherwise.
3. Register one Console telemetry destination per backend, so the Claude API's own spans arrive there. Only organization admins can add one, under Settings > Telemetry destinations, and API spans exist on the Claude API only.

A destination's Content mode is independent of the SDK setting, so Gunnar sets each deliberately.